`"next_user_message"`, as the `clear_at` value of a `role: "system"` message, ties visibility to what follows in `messages`. In the Claude Messages API beta enabled by `mid-conversation-system-clear-at-2026-08-21`, the model receives the message's text only as long as no `role: "user"` message appears after it. The content of that user message does not matter here: one made up solely of `tool_result` blocks counts like any other.